Embedded API docs, negative rules, tutorials, and preemptive file preloads are four things that one Claude marketplace listing treats as anti-patterns in agent-instruction files, a category that includes CLAUDE.md, AGENTS.md and their variants. The listing says its plugin detects patterns like these. That plugin, which audits bloated instruction files and rewrites them lean, is called MSApps Agents MD Optimizer.